`request_id` is a top-level field of the `400` error body that the Claude API returns for a bad `anthropic-beta` value, meaning an invalid beta name or a beta that the organization has no access to. It sits beside `type` and `error`, not inside `error`. The nested `error` object holds its own `type` and a `message`.

```json
{
  "type": "error",
  "error": {
    "type": "invalid_request_error",
    "message": "Unexpected value(s) `invalid-beta-name` for the `anthropic-beta` header. Please consult our documentation at platform.claude.com/docs or try again without the header."
  },
  "request_id": "req_011CcnGfC9fELffo2EALu4Wd"
}
```